Access Transparency is an Anthropic feature that records an event whenever Anthropic personnel read an organization's retained Claude Messages API or Claude Code content. Anthropic announced its availability in the claude.com changelog under the title "Access Transparency is now available." It is offered on request, and the organizations that can ask for it are those that are eligible.